**Microsoft Foundry shop here, with a second workload on Amazon Bedrock. Is Claude's parallel tool calling limited to certain models or still in beta on those?**

Neither limit applies. Parallel tool use, in which one Claude response carries several `tool_use` blocks, is available for all models through the Messages API on these four platforms:

- Amazon Bedrock
- Amazon Bedrock (bedrock-runtime)
- Claude Models on Google Cloud (Google managed)
- Microsoft Foundry

In the Messages API the feature is on by default, so both workloads should expect multiple tool calls in a turn and return all the `tool_result` blocks in one user message. To turn it off, set `disable_parallel_tool_use: true` inside `tool_choice`. The beta status you may have seen refers to Managed Agents on the Claude API, Claude Platform on AWS, and Claude Models on Google Cloud (Anthropic managed).